Nudging Claude toward shorter answers after every tool call means inserting a user message behind each tool result. In Python, with the beta tool runner from the Claude SDK, act only on `tool_use` turns that produce a result other than `None`. Make no change when Claude calls no tool, because untouched state is what allows the loop to finish.

```python
for message in runner:
    if message.stop_reason != "tool_use":
        continue
    tool_response = runner.generate_tool_call_response()
    if tool_response is not None:
        follow_up = {"role": "user", "content": "Please be concise."}
        runner.append_messages(message, tool_response, follow_up)
```

The assistant message, tool result and note all go in through `runner.append_messages()`, since the runner won't add the first two itself.